**Q: None of Claude Code's modes match what I want exactly. Can I always allow one tool and always block another?**

Yes. Pick the permission mode closest to your needs, then add permission rules on top of it. The mode sets the general level of what Claude does without asking, while permission rules pre-approve or block specific tools. Deny rules apply even in `bypassPermissions`, the mode that otherwise runs nearly everything unprompted.

Two more points affect the outcome. Each permission mode has its own rule for writes to protected paths, so switching modes can change how such a write is handled. Rules also rank against hooks and mods in a precedence order that has exceptions, which matters if you use either of those.